**Feature spec: "Branch" and "Start fresh" buttons for a chat app on Claude Haiku 5.5**

Users want to explore alternatives from a point in a chat and to continue an overlong chat. The app calls the Claude API with Claude Haiku 5.5, a preserved-thinking model. Each `thinking` block carries a signature recording the `system` prompt, `tools` and messages before it, and the API requires a match on replay.

**Branch.** The new thread replays the parent's history without any alteration up to the fork point, then diverges. This is the only way for a new thread to retain the reasoning. Any other new conversation cannot inherit thinking and begins from a summary.

**Start fresh.** The app performs simple compaction, which is the recommended client-side shape:

1. Condense the conversation into a single message.
2. Open the next request with that summary and the user's new turn.
3. Send no earlier turns and no earlier thinking.

The summary is an ordinary user message, so the request holds no thinking that could be rejected.

**Cheaper variant.** Summarizing only the last twenty turns and discarding everything before them is acceptable. It still qualifies as simple compaction, on the condition that nothing older than the summary is sent again verbatim.

**Thread identity.** Every thread, branches included, gets its own session key. If keys collide and a block from some other conversation lands in a request, the check fails with `kind=unrelated` / `pattern=foreign_prefix`. QA should file that result as a session-keying bug and not as an edit to history, and the remedy is to correct the key.